**A tool returned a screenshot. Does my security server receive the image data?**

It doesn't. In Inference hooks, a Claude Enterprise feature, a `tool_result` block's `content` is the tool's output as text, with its parts joined by newlines. Binary parts such as images are swapped for placeholder markers, and raw bytes are never sent. The block has three more fields: `is_error` says whether the call failed, `tool_use_id` holds the `id` of the matching `tool_use` block, and `tool_name` names the tool. Because `tool_name` is on the result itself, your policy can condition on which tool ran without cross-referencing an earlier block, though it can be `null` when the name isn't known.